**I'm new to TRES Finance and need asset prices for a whole week. Can I set a date range on Asset Fiat Values and get it in one file?**

One file won't cover it. Asset Fiat Values (`DAILY_ASSET_PRICING`) covers a single 24-hour period, giving hourly asset pricing for that day, according to the tres-report-advisor skill in the TRES Finance plugin for Claude Code. Pricing across several days means generating multiple exports. For a full week, plan on running the report once for each day you need, which comes to seven separate exports.